**I assumed I could identify the user with `user_identity` in a Zoom Cobrowse JWT and tack on a few fields of my own. Is that fine?**

No on the first point, and generally no on the second. The Cobrowse SDK authorization reference in the partner-built Zoom plugin (in Anthropic's knowledge-work-plugins repository) says Cobrowse token validation is strict. The claims, meaning the named fields in the JWT payload, must be spelled exactly `user_id`, `app_key`, `role_type`, `user_name`, `iat` and `exp`. It singles out your case: the user's identifier goes in `user_id`, not `user_identity`. As for extra fields, the reference advises against adding unrecognized custom claims unless Zoom's docs explicitly support them for the SDK version you are using.